# Sounding Like the Owner: Drafting Rules in outreach-composer

Anthropic's Small Business plugin, kept in the GitHub repository anthropics/knowledge-work-plugins, includes a skill called outreach-composer for writing outreach email to prospects. The skill carries a reference file, `gotchas.md`, that catalogs "the failure modes that get an owner to stop using this skill after one bad draft." Every entry explains why the failure matters and then sets a bad approach beside a good one. Three entries concern whether a draft reads as if the owner wrote it.

**Voice comes before drafting.** The file holds that trust is won or lost on the first draft, and that a generically competent email confirms the owner's fear of sounding like a bot. Claude is therefore told to read the shared voice profile, the stored record of how the owner writes. When the profile is empty, Claude asks to read the owner's last 20 sent emails to customers, or asks the owner to paste three they were happy with.

**A fact replaces the compliment.** "I've been following your work and I'm impressed by what you're building" is, according to the file, the most recognizable line in cold email, and it signals a mass send in the first sentence. The preferred opener states something specific, such as "Saw you filed for the Kellogg Street building. Congratulations." A fact beats a compliment and proves someone actually looked.

**Templates do not count as personalization.** A merge field is a placeholder filled in per recipient, as in this rejected example:

```
Hi {{first_name}}, I noticed {{company}} is doing great work in the
{{industry}} space.
```

Recipients recognize such a template instantly. Each message should open with that company's own trigger, meaning the specific reason for contacting it. Twelve prospects call for twelve different first lines, and a prospect without a trigger gets a shorter, honestly cold message.